**What `blocked`, `awaiting_approval` and `open` mean for an NCR**

A nonconformance report (NCR) whose violated requirement could not be located is given the status `blocked`. One that the quality owner has not yet approved is `awaiting_approval`, and approval moves it to `open`. These values sit beside a summary of containment, the customer-notification clock for escaped parts, the finding on recurrence and a note on whether the earlier fix held. Together they make up one row, keyed `<site>_<ncr_ref>`, which the `ncr-writeup` skill of the Claude for Manufacturing plugin writes to the site's Quality Register.